"If the deployments already point at the new agent in this commit, deleting the old one is safe, isn't it?" The question comes from a developer on a brewery's inventory-forecast tool, whose change adds an agent, edits each deployment to use it, and deletes the old agent's block.

It isn't safe. In the Anthropic Terraform provider, destroying or replacing an agent permanently archives all of its deployments. Repointing them in the same apply doesn't help, because by default Terraform destroys the old agent first. Reading the plan won't reveal the problem, since the plan doesn't show the archiving.

The change has to become two applies. The first adds the new agent, updates each deployment's `agent` argument (and `version`, if set), and turns off the old agent's deletion protection. Once it succeeds, the second removes the old agent's resource block.